**Working with one existing domain on a Claude Tag bundle**

*Using the Anthropic Go SDK, how do I fetch, edit or remove a single domain of a bundle, and which HTTP requests will those calls produce?*

The beta resource `client.Beta.Organization.ClaudeTag.Bundles.Domains` has three single-domain methods, each taking a `domainID` string after the context. They all target `/v1/organizations/claude_tag/bundles/{bundle_id}/domains/{domain_id}`, and the verb is what differs:

```text
Get     GET     returns *anthropic.BetaClaudeTagBundleDomain
Update  POST    returns *anthropic.BetaClaudeTagBundleDomain
Delete  DELETE  returns *anthropic.BetaClaudeTagDeletedBundleDomain
```

Fetching and editing give you the same domain type, whereas removal gives you the separate deleted-domain type. An edit looks like this:

```go
// params is an anthropic.BetaOrganizationClaudeTagBundleDomainUpdateParams
domain, err := client.Beta.Organization.ClaudeTag.Bundles.Domains.Update(ctx, domainID, params)
```